**Side by side, what changes between the call that starts a Claude message thread and the call that extends it? Python, please.**

Three things change: `thread`, `messages`, and whether `system` is present. Message threads are a beta on the Messages API, so both calls carry the beta.

```python
# create
client.beta.messages.create(
    model="claude-opus-5-6", max_tokens=16000, cache_control={"type": "ephemeral"},
    system=SYSTEM,
    messages=history + new_messages,
    thread={"type": "create"},
    betas=["message-threads-2026-08-12"],
)
# continue
client.beta.messages.create(
    model="claude-opus-5-6", max_tokens=16000, cache_control={"type": "ephemeral"},
    messages=new_messages,
    thread={"type": "continue", "previous_message_id": previous_id},
    betas=["message-threads-2026-08-12"],
)
```

Here `history` is your own copy of the conversation and `previous_id` is the latest response `id`. The continue call omits `system` and `tools`; sending either, even as `null`, returns a 400. The fixed fields, in this example `model`, `max_tokens` and `cache_control`, stay the same on both calls.